**Q:** We removed a tool from our agent mid-session in Claude Managed Agents, with async tools on. If a script that's still running calls it, which event should I watch for?

**A:** There is none. With async tools (beta, header `managed-agents-2026-04-01`), a call to a tool that the session doesn't have never runs and produces no event, whether the agent or a script makes it. The agent gets an error. The outcome is identical when the agent calls one of its tools outside a script. One failure differs: a call to a tool of an MCP server that the API couldn't use fails as well, but it can have events. Calls are a script's only route to files, the network, and credentials.